**If a Claude Managed Agents agent makes network calls while it runs, do I need to add anything to our IP allowlist for them?**

No, because the allowlist never sees that traffic. In a Claude Platform organization, IP allowlisting (beta) doesn't apply to the agents themselves or to any networking in the Claude Managed Agents runtime. It won't block those calls, and you can't use it to restrict them. What it checks are the requests made to five Managed Agents endpoints: Agents, Sessions, Environments, Vaults, and Memory stores. Those requests must come from a listed address whether they carry an API key or a Workload Identity Federation token, so list the networks your calling systems use.